# Scenario review: the Slack cleanup and the missing transcripts

This is an illustrative review of a mistake with Claude Tag, whose sessions a Claude Enterprise organization reads through the Compliance API's remote session endpoints.

**What happened.** An administrator consolidating Slack workspaces uninstalled the Slack app from one of them. A week later an engineer tried to pull that workspace's Claude Tag transcripts and found none.

**First wrong belief: "we have six years."** The engineer had in mind the rule for local sessions, which run on users' machines. Those transcripts last 6 years by default, or a finite custom conversation retention period if the organization set one, or 30 days under HIPAA readiness. Claude Tag transcripts, like other remote transcripts such as Cowork in the cloud, come with no default period.

**The trigger.** Uninstalling the app from a workspace is one of four events that delete Claude Tag transcripts. The other three:

- removing a channel from Claude Tag, apart from what a channel removal leaves
- deleting a channel in Slack
- disconnecting the Slack workspace or Enterprise Grid

Removing the organization-wide installation from an Enterprise Grid would not have deleted them.

**Second wrong belief: "the transcript is our channel archive."** Claude doesn't receive every Slack post, so even an intact transcript could lack some. Nor does it map cleanly to human authors. Other bots' posts and messages from other Claude sessions mostly return as `user` messages with a `delivery` object describing how they arrived and, where recorded, who sent them. A `user` message without `delivery` can still be an app's post through someone's Slack account, or Claude's answer from that person's own session.

**Changes adopted.** Transcripts that must be kept are exported before any channel removal or workspace disconnection, and Slack history is retained separately where every post matters.